**Telling "queued" from "handled" for events sent to Claude Managed Agents, in Go and Java**

*We have clients in both languages and want to show a pending badge. Is there a field for that?*

Check the processing timestamp. In Claude Managed Agents (beta), every event in a session's history has `processed_at`, set when the event finishes processing. Go and C# name it `ProcessedAt`; Java and PHP name it `processedAt`.

While an event you sent is queued behind earlier events, the field is `null`. Go shows that as `time.Time{}`, Java as `Optional.empty()`, Python and Rust as `None`, and Ruby as `nil`.

Three event types won't need the badge: `user.define_outcome`, `user.custom_tool_result`, and `user.tool_result`. They are processed on receipt, so they are echoed back with the timestamp already filled in.